A summarizer sends Claude many tokens and receives few, while a story generator does the reverse. From November 20, 2024, those two directions each had a per-minute limit of their own in the Claude Messages API. The update on that date retired the former tokens per minute rate limit in favor of input tokens per minute and output tokens per minute rate limits.